`POST /api/v2/pages` creates a page in Confluence Cloud, according to the confluence-api skill in Anthropic's claude-tag-plugins repository. The request body names the space, a status of `current` or `draft`, the title, the parent and the content:

```
{"spaceId","status":"current"|"draft","title","parentId","body":{"representation","value"}}
```

Both `spaceId` and `parentId` are numeric strings. The title has to be unique within its space.